The overall score of an invoice-extraction tool went up after a prompt edit, yet its developer suspects a few individual invoices got worse. She needs to see each test case across rounds and jump to its transcript. Her copy of the claude-api skill does not have the full viewer script, `build-report.mjs`, on disk.

For this case the eval hill-climbing workflow (`/claude-api hillclimb`, which improves a Claude app by repeated runs of a fixed eval) uses the lite builder, `shared/evals/report/build-report-lite.mjs`, relative to the skill's base directory. She runs it with `node` or `bun` on `.claude/hillclimb/<flow>/`. It writes a summary table plus one row per case, showing the primary metric for each round and linking to each trace file, the saved transcript. Reading along an invoice's row shows where it dropped. The lite report displays only the primary metric.